**The `format_document` prompt pattern (Python MCP server)**

`format_document` illustrates how a prompt, a pre-built instruction for clients, is coded in a Python MCP server. The `@mcp.prompt` decorator names it "format" and describes it. The function accepts `doc_id`, inserts it into an f-string called `prompt`, and returns that text as one `base.UserMessage` in a list.

```python
from mcp.server.fastmcp.prompts import base

@mcp.prompt(
    name="format",
    description="Rewrites the contents of the document in Markdown format."
)
def format_document(
    doc_id: str = Field(description="Id of the document to format")
) -> list[base.Message]:
    prompt = f"""
Your goal is to reformat a document to be written with markdown syntax.

The id of the document you need to reformat is:

{doc_id}
"""
    return [
        base.UserMessage(prompt)
    ]
```